The outline-builder skill in the claude-for-legal law-student plugin from Anthropic has markers for points that it cannot settle alone. `[CHECK CLASS NOTES — professor may have emphasized something here]` appears in areas where a professor's particular emphasis matters and the skill has no way to know it. `[EXCEPTION UNCLEAR — casebook mentions an exception, find the rule]` appears where an exception is known to exist but its detail remains unresolved.